**Q: The detailed examples in the Building Effective Agents Cookbook are Jupyter notebooks, right? Which files cover the basic, evaluator and orchestrator workflows?**

That's right, the cookbook's README points readers to Jupyter notebooks for detailed examples. In the `patterns/agents` directory of the `anthropics/claude-cookbooks` GitHub repository, the three files you are asking about are:

- `basic_workflows.ipynb`, titled Basic Workflows
- `evaluator_optimizer.ipynb`, titled Evaluator-Optimizer Workflow
- `orchestrator_workers.ipynb`, titled Orchestrator-Workers Workflow

These are the first three of six notebooks linked under "Getting Started" in the Building Effective Agents Cookbook, which serves as the reference implementation for the "Building Effective Agents" blog post by Erik Schluntz and Barry Zhang.